**From intake to diagnosis without starting over**

A car repair shop's assistant begins by collecting symptoms, then shifts to diagnosing. At the shift, the code rewrites the system prompt, swaps the tool list and asks for more thorough answers. The developer wants the same shift while keeping the prompt cache, which reuses an already processed prompt prefix to save time and cost.

Claude Platform has a cache-preserving feature for each of the three changes:

- A mid-conversation system message adds the diagnostic instruction partway through, leaving the top-level system prompt and the cached prefix before it unchanged.
- Mid-conversation tool changes offer or withdraw tools while the tools array stays as it was, so the cached prefix remains valid.
- Per-message effort uses a per-message `output_config` to change the effort level for later turns. Effort controls how many tokens Claude spends on a response.